A retry that follows a refused Claude API request has matching requirements to meet when a credit token is involved. Whether the refusal has such a token is decided by documented conditions, and handling is specified for every mode and platform individually. The Claude Platform feature behind the token is fallback credit, and these rules fall under Fallback credit redemption.